**Session groups in the Claude Code VS Code extension**

Groups organize conversations in the sessions list of the Claude Code VS Code extension. Right-click a session to add it to a new or existing group or to remove it from one; the menu's labels depend on the **New Look** setting. To move several together, `Cmd`-click (Mac) or `Ctrl`-click (Windows/Linux) each session and right-click the selection. A right-click on a group's header lets you rename or delete the group. When a group is deleted, its sessions return to the ungrouped list.